A Python developer who turns response blocks into dictionaries manually may find the Claude API refusing a resent conversation summary. The cause can be two null fields, `text` and `citations`, which a bare `model_dump()` adds to the `compaction` block. When calling `client.messages` with self-serialized blocks, `to_dict()` or `model_dump(exclude_none=True)` avoids them. The recommended route for on-demand compaction (beta header `compact-2026-09-04`) in the Anthropic Python SDK is `client.beta.messages`. With `summary` as the compaction response, manual serialization looks like this:

```python
content = [block.model_dump(exclude_none=True) for block in summary.content]
```